Connect tokens for Claude Enterprise MCP tunnels are displayed once, after an Owner creates them in claude.ai. The Owner passes the new token to the operator through the team's secrets manager and leaves the old token active, because revoking it would disconnect any install of the tunnel stack that still uses it. The operator writes down the new token's expiry and then switches every install that runs on the old token.